**Can a teammate with read-only access follow a live session's event stream, or does streaming need something higher? We're on Claude Models on Google Cloud (Anthropic managed).**

Read-only access covers it. `GET /v1/sessions/{session_id}/events/stream` is authorized by the Google Cloud IAM permission `sessions.get`, which `roles/claude.viewer` holds along with `roles/claude.user` and `roles/claude.admin`.

That one permission reaches further than the stream. It also authorizes reading the session itself, its event history, its resources and its threads, including each thread's events (`GET /v1/sessions/{session_id}/threads/{thread_id}/events`) and stream (`GET /v1/sessions/{session_id}/threads/{thread_id}/stream`). Keep the consequence in mind before you grant the role: someone with `roles/claude.viewer` can read the full event history of every session, so your teammate's view isn't limited to the one being followed.